Deny Spend Limit Increase Request is the Claude API endpoint that denies a pending spend limit increase request. It is called with POST, takes the request's ID as the `spend_limit_increase_request_id` path parameter, and has a path ending in `/deny`. It belongs to the Increase Requests resource together with the list, get and approve endpoints.

```
POST /v1/organizations/spend_limit_increase_requests/{spend_limit_increase_request_id}/deny
```